"research the competitive landscape for AI code editors and cite your sources" and "extract the content from this URL" are two example prompts suggested for a Claude Code plugin that works with real-time web data. According to that plugin's marketplace listing, a request to Claude to search the web is enough for Claude to use the installed plugin automatically. The plugin in question is Tavily.